A freelance developer, Jonas, opens an old laptop that still has a Claude Code release from before v2.1.260. He tries to change models and reads `plugin hooks could not be loaded, so PreModelSwitch hooks could not be checked; see the debug log`. He tries again later in the session and is refused again, though no organization manages plugins for him.

Before v2.1.260, this was the wording of Claude Code's managed-plugin refusal, concerning PreModelSwitch hooks, which approve or deny model switches. Those versions retried the plugin load once and then refused later switches in the session, even when the organization managed no plugins.

On such a version, Jonas should restart the session, which runs the plugin load again. Versions from v2.1.260 up to but not including v2.1.323 word the refusal as `so organization-managed PreModelSwitch hooks could not be checked`, and updating to v2.1.323 or later stops it.